For a trade-show booth with unreliable Wi-Fi, the maker of a wine-pairing kiosk wants canned replies in place of live Claude calls. She sets up the mocking library `respx` in her demo script, yet it never catches a single call.

The cause is that `respx` patches `httpx`, whereas the Anthropic Python SDK sends requests with `httpx2`, an API-compatible fork. Tools that patch `httpx` itself do not see the SDK's requests by default. That group also includes `pytest-httpx`, Sentry's `httpx` integration and OpenTelemetry's `HTTPXClientInstrumentor`.

One call at startup fixes it, provided it runs before anything imports `httpx`:

```python
import httpx2

httpx2.alias_httpx()  # once, before any import of httpx
```

From then on, `import httpx` resolves to `httpx2`. The effect covers the whole process, not just the module that made the call.